**Getting a resource ID from a Claude API webhook event**

Code that needs the ID of the resource behind a Claude API beta webhook event should read the field named after that resource: `session_id` on a session event, `agent_id` on an agent event, `deployment_id` on a deployment event. The event data also has a generic field whose meaning depends on the prefix of `data.type`, because it holds the ID of whichever resource that prefix names. That generic field is `id` within `data`, and it is deprecated in favor of the resource-named fields.